The backend of a trivia app for sports fans is deliberately thin, and its author wants the API itself to try a second model whenever a streamed answer is declined. The app calls Claude Haiku 5.5 through the Messages API.

What he describes is server-side fallback, which retries a refused request on another model inside the API. Claude Haiku 5.5 doesn't support it. The remaining retry option is client-side fallback, which runs in the SDK, but on Claude Haiku 5.5 it retries only some of the refusals in a stream. The Client-side fallback reference lists which ones for each SDK.

His app therefore needs its own handling. When a stream ends with `stop_reason` `"refusal"`, meaning that a safety classifier stopped it, the app replaces any partial text with a message and drops the declined turn from the conversation history.